One permission covers both claude.ai content and session data in Anthropic's Compliance API. An integration that downloads a claude.ai chat, file, or project can use the same scope to list users' sessions in Claude apps and agents (Claude Code and Cowork are examples) and to fetch their transcripts. The credential for both tasks is a Compliance Access Key (`sk-ant-api01-...`) that holds `read:compliance_user_data`.